Hugo wants an extra line of his own beneath Claude Code's animated working indicator. He assumes he has to rebuild the animation himself to stack text under it.

A mod, a Claude Code plugin with JavaScript hooks, can reuse the original. At render sites that Claude Code already draws, such as `Spinner`, calling `next(e)` in a `ui.render` hook returns a reference to Claude Code's drawing, `{ type: 'engine', ref }`, unless a mod that runs after his returned a tree of its own. He can return the reference as it is, or place it in a `Box` beside his elements:

```javascript
on('ui.render', { component: 'Spinner' }, async ($, e, next) => {
  const { Box, Text } = $.ui.resolve(e)
  const theirs = await next(e)
  return Box({ flexDirection: 'column', children: [theirs, Text({ children: ['under the spinner'] })] })
})
```

The spinner animates as before, with `under the spinner` below it. Changing what's inside the drawing means passing `next` a copy of the event with different props.